**Q: I support a mix of Windows laptops, Macs, and browser-only users. Which PowerPoint versions will the Claude add-in run on?**

Claude for PowerPoint supports three environments:

* PowerPoint on the web.
* PowerPoint on Windows with a Microsoft 365 subscription, build 16.0.13127.20296 or later.
* PowerPoint on Mac, version 16.46 or later.

On Windows, check both conditions, since the subscription and the build number are each part of the requirement. Macs have a second requirement too: besides PowerPoint 16.46 or later, the machine needs macOS 13.3 or later, and anyone on an earlier macOS should use PowerPoint on the web in a current browser. Claude for PowerPoint is generally available on Pro, Max, Team, and Enterprise plans.